**Subagent versus context editing or compaction**

A subagent handles one self-contained step that produces bulky intermediates, optionally on a cheaper model, keeping that material away from the main Claude agent. Context editing and compaction address a different origin of bulk: results that pile up across a long loop. On the Claude API, the origin of the bulky context selects the lever. A subagent is the wrong pick when the deciding model needs the intermediate context in order to judge well.